An eval that only cares about latency and cost can narrow the runtime fields in its hillclimb report on Claude Platform. With no selection made, the renderer falls back to a default set of six fields: `cost_usd`, `in_tokens`, `out_tokens`, `web_searches`, `tool_calls` and `latency_s`. The selection is made through an optional top-level array in `state.json` named `perf_fields`.

```json
"perf_fields": [{ "id": "latency_s" }, { "id": "cost_usd" }]
```